**Q: I recall that a backend can end a Zoom RTMS stream with a proper protocol message. Is that so?**

A: It is. The March 2026 notes in the RTMS manual WebSocket example of the partner-built Zoom plugin (anthropics/knowledge-work-plugins) say that `STREAM_CLOSE_REQ` (msg_type 21) and `STREAM_CLOSE_RESP` (22) let the backend terminate a stream cleanly. The example sends msg_type 21 with the `rtms_stream_id` over the signaling WebSocket, which is the control-plane connection, and returns early if no signaling connection exists for that stream:

```javascript
function closeStream(streamId) {
  const signalingWs = signalingConnections.get(streamId);
  if (!signalingWs) return;

  signalingWs.send(JSON.stringify({
    msg_type: 21, // STREAM_CLOSE_REQ
    rtms_stream_id: streamId
  }));
}
```